Two colleagues at a game studio are writing a runbook for their localization pipeline. One remembers being asked about end users during setup, the other saw no such prompt, and they disagree over which step comes next.

Both memories can be right. On Claude Platform, the Claude Console might ask about end users when you create a workspace with Enterprise Frontier Safeguards (EFS) on, or when you turn on EFS for a workspace. The studio holds its key and bucket and answers No, so one user profile covers the application. If no approved profile exists yet, the runbook needs a branch. When the Console asked, answering **No** with EFS selected creates or selects the profile. When it didn't, the studio creates an `application` user profile and requests EFS approval for it.